**Submitting time for billing from Claude**

Submitting time entries for billing from Claude comes with two conditions: the entries must be eligible, and submission happens after confirmation. Creating, updating, and archiving entries has its own limit, since those actions cover the user's own time entries. Starting and stopping timers is available too. These capabilities belong to the connector for PointOne, the AI-powered timekeeping and billing-compliance platform for law firms listed in the Claude marketplace.